Two uppercase ASCII letters are all that the Claude API verifies when a platform states where a user profile's entity is located. The expected content is an upper-case ISO 3166-1 alpha-2 code such as `US`, but validation covers the form alone. The code should describe the end-user or company behind the profile, never the platform itself, and it belongs in the optional `country` field inside `external_user_details`.